**Design note: what repeats when an EFS platform on Google Cloud uses two regions**

*Context.* Our platform offers Claude to end customers from Google Cloud with Enterprise Frontier Safeguards (EFS), a beta feature (Preview in Google's terms) that stores retained prompts and responses in our buckets. We use two EFS regions, `us` and `eu`. A region is a group of endpoints, and each needs its own bucket.

*Per bucket: notifications.* Each bucket gets two Pub/Sub notifications so we see every Safety Case and Safety Notice. We enable `pubsub.googleapis.com` in the bucket project and loop over the prefixes, running this once per bucket:

```bash
for PREFIX in review-cases/ review-notices/; do
  gcloud storage buckets notifications create gs://YOUR_BUCKET \
    --topic=efs-cases --event-types=OBJECT_FINALIZE \
    --object-prefix=$PREFIX --project=BUCKET_PROJECT_ID
done
```

*Per region: key permissions.* We opted into our own Cloud KMS key and share it across both regions. The EFS key service has a different service account address for each region, marked `ar-us`, `ar-eu`, or `ar-global`, and each one in use needs `roles/cloudkms.cryptoKeyEncrypterDecrypter` and `roles/cloudkms.viewer`. Two regions mean four bindings:

```bash
for R in ar-us ar-eu; do
  for ROLE in roles/cloudkms.cryptoKeyEncrypterDecrypter roles/cloudkms.viewer; do
    gcloud kms keys add-iam-policy-binding KEY \
      --project=KEY_PROJECT_ID --keyring=KEY_RING --location=LOCATION \
      --member=serviceAccount:cmek-service@pinnacle-antfort-$R.iam.gserviceaccount.com \
      --role=$ROLE
  done
done
```

*Operational consequence.* EFS does not require this key. We adopted it because disabling it blocks access to the encrypted records, the encrypted copies of prompts and responses. The same action halts end customers' requests, so our runbook treats disabling the key as a step that interrupts service.